**Returning a toolset setting to its default**

Going back to a default means writing the default down. If you remove `default_config` from a toolset in a Claude Managed Agents agent file, or strip out its `permission_policy`, the sync can say that nothing differs while the earlier value stays active. Later, an unrelated edit to the same agent can flip the key to its default with no sign of that in the plan. Emptying the key to `{}` should be avoided as well. State the complete value you want whenever `ant apply` (Anthropic CLI 2.18.0 or later) should change or reset a key inside a field.